A support engineer named Imani is new to Sentry. She has to sign in from her terminal, look at the issues in one project, and later try an API call. A colleague mentioned an add-on for Claude that might cover this, and she wants to check that her questions fall within its range.

They do. The Sentry CLI plugin in the Claude marketplace includes a skill named `sentry-cli`, a guide to using Sentry's command-line interface (CLI). The skill's description states when it should be used: when the user asks about viewing issues, events, projects or organizations, about making API calls, or about authenticating with Sentry. Imani can match her tasks to that list. Signing in is authentication, looking at a project's issues comes under viewing issues and projects, and her API call is named directly.